**Briefing: what the Graphing Calculator plugin for Claude contains**

*Purpose.* Graphing Calculator turns a typed formula into a graph. According to its Claude marketplace listing, at claude.com/marketplace/plugins/graphing-calculator, the result is more than a bare curve: the zeros, the high and low points and the crossings are calculated and then marked. The listing carries an "Add to Claude" link that opens in a new tab.

*Contents.* Two components appear under "What's included".

The first is called "Pagespool for gnuplot". It connects to api.pagespool.com.

The second is named `graphing-calculator`. Its description says when it applies, beginning with the words "Use when someone wants the graph of a formula".

*Kinds of graph named for `graphing-calculator`.* The description offers these as examples:

- a line
- a parabola
- a sine curve
- a circle
- an inequality
- a polar curve
- a parametric curve
- a surface in 3D

Two of these terms are less familiar than the rest. A polar curve gives each point by an angle and a distance from the origin. A parametric curve gives the coordinates of each point as functions of a separate variable.

*Subjects.* Physics and engineering are both named in the description as fields that a graphing task may come from.

*Names to keep apart.* The plugin as a whole is titled Graphing Calculator, while `graphing-calculator`, in lower case with a hyphen, is one of the two components inside it. The address api.pagespool.com is listed for the other component, "Pagespool for gnuplot".